An API gateway engineer turned on token validation and watched desktop requests get rejected, although the users had signed in successfully with their work accounts. The gateway sits in front of Microsoft Foundry, and the client is Claude Desktop on 3P (the third-party-provider deployment) with `inferenceFoundryBaseUrl` pointing at the gateway.

Claude Desktop sends the gateway exactly the credential it would send Microsoft Foundry. Depending on the setup, that is the API key, the output of the credential helper (an executable that prints the credential), or, with in-app Entra ID sign-in, each user's Entra ID token. Those tokens are issued for the Azure Cognitive Services audience, so a gateway that validates tokens must accept that audience. Because real credentials travel to this URL, point the key only at a gateway or proxy that you run.